`ant` CLI 1.3.0, released on 2026-04-23, added API support for the public beta of CMA Memory, where CMA refers to Managed Agents. The same version of Anthropic's command-line tool changed how file input is handled: when reading input from files, the CLI began sending the filename and the content type.